An automated test for a comic-script drafting tool sends Claude five requests, waits ten seconds, and checks that the organization's token report went up. It fails every run.

The test expects real-time data, which the legacy Usage and Cost API does not give. Usage typically reaches `/v1/organizations/usage_report/messages` within about 30 minutes after a request completes, and delays can be longer. In addition, a time bucket (the fixed `1m`, `1h` or `1d` interval that usage is aggregated into) is returned only once it has ended, so the current UTC minute, hour or day is always left out. A bucket that closed in roughly the last 30 minutes can be empty or incomplete until its usage arrives.

The check should therefore run later and read only buckets that ended more than half an hour ago, allowing for longer delays. This API is for Claude Console organizations; new integrations should use the Usage and Cost Analytics API (beta).